# Worked example: finding the day a project's cost jumped

An administrator at a Claude Enterprise organization sees that November's spend is higher than expected and wants to know which claude.ai project drove it, and when. The Usage and Cost Analytics API can answer this, since the organization has access to project tags (labels such as `cost_code` set on projects). Grouping by project or project tag is in beta.

Her usual monthly request groups by both `claude_project_id` and `tags.claude_project[cost_code]`. Cost codes don't matter for this question, so she removes the tag value, leaving totals per project. Had she wanted totals per cost code, she would have removed `claude_project_id` instead. She then sets `time_bucket_width` to `1d`, which splits the result into separate rows for each day. In the Python SDK:

```python
client = anthropic.Anthropic()

rows = client.beta.organization.analytics.cost.list(
    starting_at="2026-11-01T00:00:00Z",
    ending_at="2026-12-01T00:00:00Z",
    group_by=["claude_project_id"],
    time_bucket_width="1d",
    limit=1000,
)

for row in rows:
    print(row.starting_at, row.group.claude_project_id, row.cost.amount)
```

One project stands out, so her next step is to add a project filter and receive only that project's rows.

To see tokens rather than money, she sends the same parameters to the API's usage endpoint. Her loop needs one adjustment there, because those rows carry `usage` where the cost rows carry `cost`.

All of these variations share one ceiling: a request can cover up to 31 days, whether it is grouped by one value or two, filtered, split by day, or sent to the usage endpoint. November fits in a single request, while a quarter needs several. Shorter time buckets and other dimensions have limits of their own.